**Question:** I'm writing a find-and-replace script for stale links in our knowledge base. What did docs.anthropic.com and support.anthropic.com become?

**Answer:** The Claude rebrand of September 16, 2025 mapped them like this:

- Anthropic Docs at docs.anthropic.com became Claude Docs at docs.claude.com.
- Anthropic Help Center at support.anthropic.com became Claude Help Center at support.claude.com.

The docs moved once more after that. On November 19, 2025, a new documentation platform launched at platform.claude.com/docs, with docs.claude.com set to redirect there, so that is the better target for your docs links. Restrict the script to those human-facing links, because the rebrand left API endpoints, headers, environment variables, and SDKs the same.